Because fetched content is billed as tokens, a link that turns out to be a 100 kB documentation page can cost about 25,000 tokens, ten times an average 10 kB webpage. Claude Platform provides a safeguard against such accidental large fetches, with a limit that the developer picks according to budget and use case. It works for direct Messages API requests, as a setting on the `web_fetch` tool, and for Managed Agents, as a setting on the `web_fetch` entry of the toolset. The parameter is `max_content_tokens`.